**Getting through a long list when the scrollbar resists**

Handling a scrollbar or a dropdown with the mouse can be difficult for a Claude model doing computer use, Claude Opus 5.5 on the Claude API included, and the suggested fix is a prompt telling it to use keyboard shortcuts. The toolset `computer_toolset_20260801` also has a wheel action. It travels `"up"`, `"down"`, `"left"` or `"right"` according to `scroll_direction`, and `scroll_amount` sets how many wheel clicks to turn. That action is called `scroll`.

```json
{ "name": "scroll", "toolset_name": "computer", "input": { "scroll_direction": "up", "scroll_amount": 3 } }
```